**Got `end_turn` with nothing in it. Is that an error?**

*First project on the Claude Messages API. My tool was marked as running, and the next response had zero content blocks. I thought Claude always says something.*

Not always. With async tools, where your application answers a slow call with `status: "running"` and sends the outcome later, the response that ends Claude's turn can be empty: its `content` has no blocks.

If your loop stores every response, add a check before storing, and leave an empty one out of `messages`. The running call is unaffected, so keep waiting for its result. Bear in mind that two results for one call need a response from Claude between them, and a response you left out doesn't provide that separation.